**Which terms and which header apply to pausable Claude requests?**

Two sets of terms cover requests that can pause on Claude Platform: the agreement that a customer has with Anthropic (the Commercial Terms of Service are one example) and the Beta Services section of the Service Specific Terms. They apply because pausing comes from a feature that is still in beta. Streaming makes no difference to whether such a request can pause. The feature is called Resumable Messages, and the value of its beta header is `resumption-2026-10-08`.